A container named `check` holds the startup errors of a new pod when an MCP tunnel for Claude Enterprise is deployed with Helm. Proxy errors, such as `no route for host` or `refused inner TLS handshake`, are written to the proxy's log. Once you've found the message and edited a setting to correct it, finish by applying the change to the install.